A tooling lead has one worry about letting Claude resize her fixture model: the very first dimension change might land in the original file rather than in a copy.

The order of operations in Claude for Manufacturing's `adapt-prior-model.md` addresses that. In step 2, the open model is saved under a new name before any parameter changes. Claude is then told to confirm, read-only and by name, that the active document is now the new one, and to do so before the first write. From then on, every write lands in the new document.

If the check shows that the prior model, her original, is still the active document, Claude is told to stop. The file also notes that the save-as-new call has not been run through the connector in the repository, and Claude should say so where a run depends on it.